`actor.user_id` and `spend_summary` are both part of a pending spend limit increase request, the object that represents a Claude Enterprise member asking for a higher cap. The first identifies the requester. The second is live data holding the requester's current effective `amount` and `period_to_date_spend`. Together they are enough to approve or deny without any separate lookup. Pending requests are listed with `GET /v1/organizations/spend_limit_increase_requests` in the Spend Limits API, which needs an Enterprise Admin API key with the `read:spend_limits` scope.